# Write access and read-only access in a Claude Tag Bundle

Two fields control the GitHub repositories that a Bundle reaches through the Claude Tag API, a beta for Claude Enterprise organizations. `repositories` is the write access list, and `read_only_repositories` is the read-only list. An entry counts as added when it isn't in the same list in a current read of the Bundle.

An update that carries one list alone is refused with status `400` when an added entry clashes with the access that the Bundle already grants. The two refusals mirror each other:

| You sent only | The added entry | Code |
|---|---|---|
| `repositories` | covers a repository that is read-only in the Bundle | `repository_read_only` |
| `read_only_repositories` | names a repository that the Bundle grants write access to | `repository_writable` |

Both responses identify the entries in `error.details.repositories`. If the change of access is intended, send both lists. If it isn't, remove those entries, and the repository keeps the access that it has.

The SDKs spell the fields differently. C# and Go use `Repositories` and `ReadOnlyRepositories`. Java and PHP write the read-only list as `readOnlyRepositories`.

Size is checked too. A list to which an update adds an entry holds at most 1000 entries, and going past that returns `repository_limit_exceeded`, also with status `400`. The same code appears when the Bundle would hold access in more GitHub accounts, or to more repositories in one account, than a Bundle can. In each case, send a list that is within the limits. One `owner/*` entry in `repositories` grants a whole GitHub organization, but because that is the write access list, check whether it covers a repository that is read-only in the Bundle.